**Questions and answers: devices, interfaces and code forms in the GNU GPL version 3**

The answers draw on the GNU General Public License version 3, which Anthropic's anthropics/skills repository reproduces in its third-party notices.

*What does the license say about devices that block modified software?*
Its preamble observes that some devices are designed to deny users access to install or run modified versions of the software inside them, although the manufacturer can do so. This version was designed to prohibit the practice for products for individuals to use.

*Does the preamble address patents?*
Yes. It says the GPL assures that patents cannot be used to render the program non-free.

*When does a program's interface display "Appropriate Legal Notices"?*
An interactive user interface does so to the extent that it has a convenient, prominently visible feature with two parts. One part displays an appropriate copyright notice. The other tells the user that there is no warranty for the work (except to the extent that warranties are provided), that licensees may convey the work under the license, meaning enable other parties to make or receive copies, and how to view a copy of the license. Where the interface lists commands or options, as a menu does, a prominent item in the list is enough.

*Does "interface" mean the same thing in "Standard Interface"?*
That is a separate defined term. It covers an official standard defined by a recognized standards body or, where an interface is specified for a particular programming language, one widely used among developers working in that language.

*How are source code and object code told apart?*
Source code is the preferred form of the work for making modifications. Any non-source form is object code.